In a monorepo, Marguerite launches her agent script from `services/billing/`. The agent ignores the configuration her team saved in `.claude/settings.json` at the top of the repository, and she has been copying that file into each service folder to compensate.

The cause is how the Claude Agent SDK finds project files. Its `cwd` option sets the working directory where project-level inputs are looked up, and when `cwd` is unset the SDK uses the process's current directory. Project `settings.json` loads from `<cwd>/.claude/` with no parent-directory fallback, so a file two levels up is not found.

Marguerite can pass the repository root as `cwd`, which makes the top-level `.claude/settings.json` the project settings file. The file loads through the `"project"` source, so her `settingSources` list (`setting_sources` in Python) must include `"project"` or be omitted.